A crossword-puzzle publisher containerized its clue generator and placed it on Google Kubernetes Engine (GKE). The platform engineer wants those pods to prove a Google identity to the Claude API the way the company's Cloud Run services already do.

Workload Identity Federation (WIF) with Google-signed tokens takes two steps on GKE. First, enable GKE Workload Identity on the cluster. Second, bind the Kubernetes service account to a Google service account through an annotation holding that account's email:

```yaml
apiVersion: v1
kind: ServiceAccount
metadata:
  name: inference-worker
  namespace: prod
  annotations:
    iam.gke.io/gcp-service-account: inference-worker@my-project.iam.gserviceaccount.com
```

Once the binding exists, the GKE metadata server returns a Google-signed token like the one on Cloud Run and Compute Engine (GCE). The `https://accounts.google.com` issuer, the `email` claim and the fetch URL are all the same, so the engineer configures the Anthropic side exactly as for Cloud Run.